**No install is guaranteed to get a given request**

You can't count on a particular cluster or host receiving a particular request once a Claude Enterprise MCP tunnel runs in more than one place. Whichever tunnel client is connected, in any install of the tunnel stack, is able to take it. Suppose a Helm cluster and a Docker Compose host both serve the tunnel: the next request may reach the cluster or the host. The requirement that follows is identical routes in both installs.